Thinking happens before almost every reply when Claude Fable 5.2 runs at `high` effort or above, and even a greeting is included. The effort level is the control for this. When basic requests take a while or cost more than they should, run those turns at a lower effort. Prompting is a weak substitute: in Anthropic's testing, telling the model to answer directly without deliberating did not stop it from thinking at `medium` and above.